**Project ID and region: the two connection values**

Once a Google Cloud project is prepared and your account has access, pointing an app at the Google managed Claude service takes two pieces of information. One is a region, such as `global`; the other is the ID of the project. The pair does not change with the app, because Claude Desktop and Claude Code both ask for exactly these values.